**Keeping a deployment limited to coding**

An engineering manager's company runs a third-party (3P) deployment of Claude Desktop with only Code turned on, and wants it to stay that way. Nobody has ever set `desktopHome`, the setting behind the Unified Claude switch.

Leaving it unset has a deadline that depends on the version. Where only Code is on, versions 4.4212.0 to 4.23118.1 turn on Unified Claude from 12:00 PM PT on November 10. Claude Desktop v5.1231.0 (2026-11-10) changed the timing: that version waits until 12:00 PM PT on December 17, 2026. Updating delays the switch but doesn't cancel it.

To keep only Code, her administrator sets `desktopHome` to `off` wherever the deployment's settings come from.